Dog owners in Chicago ask a pet-care app about nearby off-leash parks. The developer, editing the agent in the browser, looks through the form for a place to say where users are and finds only site-list controls.

The Claude Managed Agents setting is `user_location`, which applies only to `web_search`. It is an object with `"type": "approximate"` and at least one of `city`, `region`, `country` (two-letter uppercase ISO 3166-1) or `timezone` (IANA). The Console's agent form has allow-list and block-list controls for the web tools, while `user_location` is set in the agent's Raw view, on the tool's `configs` entry in `agent_toolset_20260401`:

```json
{
  "type": "web_search",
  "name": "web_search",
  "enabled": true,
  "user_location": { "type": "approximate", "city": "Chicago", "country": "US", "timezone": "America/Chicago" }
}
```

A country that the search provider does not support, or an invalid time zone, is rejected.